Two secrets are available to the developer of a dental-office reminder service who wants to pull token totals: the key that the reminder service uses in its own workspace, and her personal key, which covers the whole organization. Only the second can do the job.

On Claude Platform, the legacy Usage and Cost API, which reports usage and cost for Claude Console organizations, accepts or refuses such keys by scope. A personal key or a service account key is accepted when it is scoped to the organization. A key scoped to a single workspace fails, and workspace keys fall in that group. An accepted key has the permissions of the user or service account behind it, so her request runs with her own permissions. For a new integration, the recommended target is the Usage and Cost Analytics API, which is in beta.